Gareth, a systems administrator who likes tidy machines, reads through a failed Claude Code plugin install message. At some point it lists a few folder paths under the words `Left on disk`. He starts drafting a small script to hunt down such leftovers and remove them.

He can drop the script. When Claude Code can't move a freshly downloaded plugin into its version folder, the `Could not move the new copy of this plugin version into <path>` message may include a `Left on disk` list. The entries are set-aside folders inside the plugin cache, the directory at `~/.claude/plugins/cache` where installed plugin versions are kept. Two events remove them: a later install of that version, or a plugin cache cleanup. Deleting them by hand isn't needed. Gareth's time is better spent closing whatever programs were using the plugin's folder and running the install again.